**The gap between server start and the repeated pause**

Agents can't be paused again until the servers are running, and running servers can immediately resume unfinished turns on a restored self-hosted Claude Managed Agents database. Those turns may make model calls and MCP calls before the administrator's pause lands. For most setups the question is whether a few minutes of use is tolerable for each credential. Where it isn't, act ahead of the restore: go to the service that issued the vault credential and revoke it there.